The `CLAUDE.md` template in the memory-management skill of Anthropic's productivity plugin (repository anthropics/knowledge-work-plugins) has five sections: Me, People, Terms, Projects and Preferences. Me gives the user's name, role, team and one sentence about their work:

```markdown
## Me
[Name], [Role] on [Team]. [One sentence about what I do.]
```

People, Terms and Projects are tables, and each one ends with a pointer to fuller files such as `memory/glossary.md`, `memory/people/` or `memory/projects/`.